A travel-booking chatbot logs every failed Claude API call, but its logging layer saves only the response body and discards the headers. When the on-call developer tries to trace a specific failure, he assumes the identifier for that request is lost and starts planning a rewrite of the HTTP middleware.

That rewrite is unnecessary for errors. Since August 19, 2025, Claude API error response bodies include the request ID directly. The existing `request-id` header remains as well, so the ID of a failed call appears in two places. His saved error bodies from that date onward already hold the value he needs, and other code that reads the `request-id` header continues to find it there. The Error shapes reference describes the body format.